**`budget_tokens` and Claude's thinking modes**

`budget_tokens` is the fixed thinking token budget that you set on each request in extended thinking, the manual thinking mode on Claude Platform. Adaptive thinking works differently, since Claude itself decides for every request whether to think and how much. In either mode, thinking means that Claude reasons through the problem in thinking blocks before writing its answer. Turning thinking off is possible only on models that allow it.